**`client.beta.messages.create` with `mcp_servers` and a late toolset (Python SDK)**

`client.beta.messages.create` is the Python SDK call for adding an MCP connector server mid-conversation on the Claude Messages API, a beta feature. It takes both headers in `betas` and the connection in `mcp_servers`, leaves existing tools like `get_weather` in `tools`, and places the `mcp_toolset` system message after the user turn.

```python
client = anthropic.Anthropic()

response = client.beta.messages.create(
    model="claude-opus-5-6",
    max_tokens=1024,
    betas=["inline-tools-2026-09-15", "mcp-client-2026-09-15"],
    mcp_servers=[{
        "type": "url",
        "url": "https://mcp.example.com/calendar",
        "name": "calendar",
        "authorization_token": "YOUR_TOKEN",
    }],
    tools=[{
        "name": "get_weather",
        "description": "Get the current weather for a location.",
        "input_schema": {
            "type": "object",
            "properties": {"location": {"type": "string", "description": "City name"}},
            "required": ["location"],
        },
    }],
    messages=[
        {"role": "user", "content": "What is on my calendar tomorrow?"},
        {"role": "system", "content": [{
            "type": "tool_addition",
            "tool": {
                "type": "tool_definition",
                "definition": {"type": "mcp_toolset", "mcp_server_name": "calendar"},
            },
        }]},
    ],
)
```